Scanning a roll of film takes a photo lab's machine a long time, and the lab's Python client notices nothing else from its agent until the scan returns. Quick price checks pile up behind it.

With a Claude Managed Agents session created with async tools, the agent goes on working during a call, so the loop that reads the event stream has to keep reading. A slow tool belongs in the background. Calls can then run at the same time, which means anything the tools share, such as the lab's single scanner, needs a guard:

```python
import threading

scanner_lock = threading.Lock()

def scan_roll(call):
    with scanner_lock:
        text = use_scanner(call)  # your own code
    client.beta.sessions.events.send(session.id, events=[{
        "type": "user.custom_tool_result",
        "custom_tool_use_id": call.id,
        "content": [{"type": "text", "text": text}],
        "is_error": False,
    }])

# in the read loop, for a scan call with evaluated_permission "allow":
threading.Thread(target=scan_roll, args=(event,)).start()
```

Price checks are answered meanwhile, in any order.